**Expiry of Claude gift subscriptions**

Claude gift subscriptions that were purchased earlier have a fixed deadline: each one expires 365 days after its purchase date. The count starts on the day the giver bought the gift. Because Claude gift subscriptions are currently unavailable to purchase, this rule matters for gifts that people already hold and have not yet redeemed.